`policy_mode: layered` on a Claude apps gateway can produce looser rules than any single policy grants. Take a `match: {}` catch-all with `sandbox.enabled: true`, one group policy with `permissions.allow: ["Bash"]`, and another group policy with `sandbox.enabled: false`. Someone in both groups is allowed `Bash` while the sandbox is off. The correction has two parts: move the policy that allows `Bash` to be listed first, and copy the catch-all's whole `sandbox` block into that policy.